A developer who wants to train Claude on their own examples for a custom task on Amazon Bedrock follows a fixed order of work: build a JSONL training file, copy it to S3, start the finetuning job, then put the finished model on Provisioned Throughput so it can be called. The upload, job launch and invocation are done from Python with `boto3`, installed in a notebook by running `%pip install boto3`. This workflow is laid out step by step in the Claude Cookbook tutorial "Finetuning Claude 3 Haiku on Bedrock", dated August 19, 2024.